**Shell commands in Claude's sandbox?**

*My understanding is that the code execution tool in the Claude API is Python-only, so I've been planning to wrap every shell step in a Python script. Is that necessary?*

No wrapper is needed for that reason. Claude Platform's code execution tool supports two languages: Python and Bash. Both run in the same kind of place, a sandboxed container. A step that is naturally a shell command, such as counting lines in a log or renaming a set of output files, can be written in Bash, and heavier data analysis can be written in Python. Together they cover what the tool is for, which is analyzing data, generating files, and iterating on solutions.